Does automatic retry on another model mean giving up live text? The builder of a wilderness first-aid study app on Claude Opus 5.6 assumes so, and plans to buffer every answer.

Buffering is unnecessary. Server-side fallback, where the API retries a request after a safety-classifier refusal, also works on streamed requests, and a different model can take over during the stream. It is in beta on the Claude API and Claude Models on Google Cloud (Anthropic managed). The request needs the beta `server-side-fallback-2026-07-01` plus `fallbacks`.

Streaming brings three cautions. A stream's total output can exceed `max_tokens`, because each attempt's limit covers only its own output. With structured outputs, unfinished JSON can precede the `fallback` block after a mid-stream refusal, so the app reads the last `text` block. The tool runner works with `fallbacks` without streaming, but its stream can fail after a fallback.